**Does `modernize-verify` only rerun the existing tests?**

It does more than that. In the code-modernization plugin for Claude Code, `modernize-verify` is the command that supplies independent proof about the modernized code, and it draws on three kinds of check. The tests are re-run from clean. The user's own canary is run again as well. Beyond those two, the command tries inputs that nobody used. These checks feed the single verdict that each module receives. The command is part of version 1.0.0 of the plugin.